**MCP connector: server adds a tool mid-conversation. Does that invalidate earlier thinking?**

It depends on which model's `thinking` blocks you are replaying. Preserved thinking checks that the conversation before a block has not been edited. With the Claude API's MCP connector, a tool list that changes between requests counts as an edit for Claude Fable 5.2 thinking blocks. The same change is not an edit for Claude Fable 5.1 or Claude Opus 5.5 blocks, so an integration that behaved well on those two can behave differently on Claude Fable 5.2. Whichever model with preserved thinking you use, test the integration, or pin the MCP server's tool list where pinning is supported.